Live output and a complete result can look like they require two reads of a Claude API stream: one to display text and one to obtain the whole message. In C# a second read would send a second request. The SDK avoids this by gathering events during the one loop that displays them, using a `MessageContentAggregator` handed to `CollectAsync`:

```csharp
var aggregator = new MessageContentAggregator();
await foreach (RawMessageStreamEvent streamEvent in client.Messages.CreateStreaming(parameters).CollectAsync(aggregator))
{
    // display output here
}
Message message = aggregator.Message();
```

The resulting `Message` includes content, tool inputs, stop reason and usage.